**Q: MCP connector, MCP tunnels... I keep mixing them up. Which problem does each one solve?**

Each removes a different chore from connecting Claude to MCP servers.

The MCP connector removes the client. It connects Claude to remote MCP servers so that Claude can call their tools, and you don't run an MCP client of your own.

MCP tunnels remove the inbound port. They connect Claude to MCP servers inside your private network over an outbound-only connection, with no inbound ports open.

To choose between these Claude Platform features, ask what is in your way. If it's building and running a client, look at the connector. If it's that the server sits inside a private network, look at tunnels.